Hana administers her company's software accounts, and a new engineer starts on Monday. She has to see who is already on the Checkly account, bring the newcomer in, confirm what the account is entitled to and add a shared environment variable that the team requested.

Checkly MCP, Checkly's official MCP server in the Claude marketplace, lists account tools for each job:

```
get-account-entitlements
list-account-members
invite-account-member
list-account-environment-variables
get-account-environment-variable
create-account-environment-variable
```

Membership is handled by `list-account-members` and `invite-account-member`, and entitlements by `get-account-entitlements`. Account environment variables have three tools. With `list-account-environment-variables` and `get-account-environment-variable`, Hana's agent can see whether the requested variable exists, and `create-account-environment-variable` creates it if it does not.